**Q: Once I have my Slack and GitHub tokens, what do I run to set up Daily brief, and what happens to the tokens along the way?**

Setup for the Daily brief quickstart in anthropics/claude-quickstarts takes two commands, and you put both tokens in `.env` between them:

```bash
cp .env.example .env        # put the two tokens in it
agents/setup.sh
```

Inside the script, a single `ant apply` creates the Claude Managed Agents resources in your workspace: the agent, environment, memory stores, vault and deployment. After that, the script adds the two credentials to the vault, which is the container that holds them, so no secret ever passes through `ant apply`. It then attaches the vault to the deployment and pauses the schedule.